**Q: Does every Claude Code hook get the same JSON on stdin? I assumed one schema covered all events.**

Only part of it is shared. Each hook event in Claude Code sends common fields, including `session_id`, a unique ID for the session, and `cwd`, the working directory at the moment the event fired. Beyond those, the data depends on the event type.

Two examples show the difference. A `UserPromptSubmit` hook, which runs before Claude processes a submitted prompt, receives the `prompt` text. A `SessionStart` hook, which runs when a session begins or resumes, receives a `source` field whose value is `startup`, `resume`, `clear`, `compact` or `fork`. Write your parsing for the particular event that the hook is registered on.